**Worked example: a shop owner's Monday with Claude's Small Business plugin**

Dana runs a shop, has a Claude Pro plan (Max, Ultra, Team and Enterprise also qualify), and has added the Small Business plugin. The plugin lets Claude work across tools such as her accounting, payments, email and calendar through skills, which are instructions for specific tasks.

She starts by typing `/` in the chat bar and picking `/monday-brief` from the list. The skill runs `business-pulse` and `report-builder` and gives her one page with cash, sales, pipeline, her calendar, and the one thing that most needs her.

For email she skips the list and writes, "Sort my inbox and tell me what needs me." A plain-English description works as well as the slash menu, because Claude picks the skill that fits and follows its instructions either way. The fitting skill is `inbox-manager`, which sorts the inbox, points out what needs her, and drafts replies in her voice. It works with Gmail, Google Calendar, Microsoft 365, Notion and Slack.

Next she runs `/restock`. Through `inventory-planner` and `ap-processor`, it figures out what to reorder, drafts the purchase orders and supplier emails, and logs them in her books. Claude shows her the result before anything sends, posts or pays, so she reads the supplier emails first.

Her last request describes a sales report in plain English. `report-builder` builds it, can draw on any data source, and saves it for rerunning anytime. With `/report-pack`, which pairs `report-builder` with `business-pulse`, her saved reports run on a schedule along with a quick business snapshot.